Reports by project and project tag, a beta feature of the Usage and Cost Analytics API for Claude Enterprise organizations, suit four jobs. They support charging work in claude.ai projects back to a cost center, a client-matter number, or another code. They show which projects cost the most. They can supply numbers for a single project or a single code. They also provide per-project usage and cost for loading into your own systems. A project tag here is a key and value label on a project.